**I wrote our EFS runbook for Claude Platform, where only the sealed data had to go in our bucket. Can I copy that paragraph into the runbook for Claude Models on Google Cloud (Anthropic managed)?**

Rewrite it, because the Google Cloud rule is tighter. With Enterprise Frontier Safeguards (EFS, in beta) on Claude Models on Google Cloud (Anthropic managed), a bucket in your own cloud account is required for all of these:

- Sealed Safety Data: prompts, responses, and model reasoning, encrypted in Anthropic's format.
- Transcripts: readable copies of a prompt and response.
- Safety Cases: the items that your team reviews.

Claude Platform requires the bucket only for Sealed Safety Data and leaves Transcripts and Safety Cases optional, so your existing paragraph would understate the requirement.